**The `.tar.gz` release archive**

The release archive is the `.tar.gz` file in which self-hosted Claude Managed Agents is delivered. Access to the download is by request: contact your Anthropic account team. Members of a Claude Console organization that has already been granted access sign in to the Claude Console at https://platform.claude.com and switch to that organization. Once downloaded, the file is unpacked as follows, with `<archive>` standing for its name without `.tar.gz`:

```bash
tar -xzf <archive>.tar.gz && cd <archive>/compose
```